**Q: I always start online courses full of enthusiasm and then forget about them by week two. Does AI Fluency for Scientists do anything about that, and what if I skip a day?**

The very first lesson deals with it. In Claude Academy's AI Fluency for Scientists (beta) course, lesson 1 is "Set a daily reminder," and it takes 2 minutes. You pick a time you can keep, 10 minutes that are usually quiet (with your first coffee or during an incubation, for example), and set a weekday reminder to come back to the course. If you miss a day, you simply pick up where you left off.